**If I ask Claude to phone a shop through Speko, the call goes out from my own mobile number, right?**

No. With the Speko plugin connected, Claude places the call from a number on your Speko account. The plugin's Claude marketplace listing gives this example request: "Call this number and ask if they are open on Sunday". Claude makes that call and then brings back two things, the transcript of the conversation and the recording of it. So you can read what the shop said about Sunday hours or listen to the call yourself afterward.